**More pieces than can be delegated at one time**

An agent asked to summarize 400 support articles has far more items than its roster of delegates can process simultaneously, so plain delegation in Claude Managed Agents (beta) would proceed batch by batch. The same holds for checking a figure against a long list of sources or applying one fix to many files. A background program of phased agents clears such a load with no batches. Each of those agents uses tokens, so a session budget has to be set. This mechanism is the workflow run, provided by dynamic workflows.